Dev, a freelance programmer building a helper for a bike shop, described his `get_current_datetime` function to Claude on Amazon Bedrock and expected it to run by itself. His logs show the function was never called, although Claude's reply clearly asked for it.

In tool use on Bedrock, Claude requests the call and the application runs it. The request arrives as a `toolUse` part in the assistant message. On receiving it, Dev's server does the following:

1. Extract the tool information from the `toolUse` part: `toolUseId`, `name` and `input`.
2. Run the actual tool function with those arguments.
3. Send back a ToolResult message, which carries the function's output, along with the complete conversation history.
4. Include the original user message and the assistant's tool use message in that next request.

Dev adds these steps after his `client.converse` call.